**What an ID beginning with `fdis_` identifies**

An identifier such as `fdis_01SDCCSbTxrXDpWc1phhtcfK` belongs to a federation issuer in the Claude API, that is, an external OIDC identity provider the organization has registered. To fetch the record behind one of these IDs, put it in the URL of Get Federation Issuer, where it fills the string path parameter named `federation_issuer_id`:

```
GET /v1/organizations/federation_issuers/{federation_issuer_id}
```

This endpoint takes an `org:admin` OAuth access token and refuses Admin API keys.